**Putting a ceiling on spending**

Omar, a finance controller at a media agency, is nervous. Thirty developers are about to get Claude Code on the agency's usage-based Claude Enterprise plan, and his only safeguard is a request in the team chat to "go easy."

Spend limits are the proper control. On usage-based Claude Enterprise plans, administrators can set them at three levels:

- the whole organization
- groups
- individual members

No cap applies on its own: with no limits set, spend isn't capped. Setting limits is the step that follows confirming each developer has a seat type that includes Claude Code, which on usage-based plans means Chat + Code or Claude Enterprise. Omar can ask the administrator for an organization-wide limit, a limit on the developer group, or a limit for a particular person.